**Claude Opus 5.5 fast mode: rate limit and Foundry availability**

Claude Opus 5.5 gained two fast mode additions on October 15, 2026, the day the feature left research preview for that model. First, it received a default fast mode rate limit in three usage tiers: Start, Build and Scale. Second, fast mode for Claude Opus 5.5 became available on Claude in Microsoft Foundry, with the condition that the deployment is hosted on Azure.